Service catalog work from Claude is covered by one request tool and four fetch tools. The request tool is `placeRequestServiceCatalogItem`. The fetch tools are `fetchServiceCatalogCategories`, `fetchServiceCatalogItemSearch`, `fetchServiceCatalogItems` and `fetchServiceCatalogItem`. Together they make up five of the 24 tools that the Claude marketplace on claude.com lists for the Freshservice plugin.